On October 22, 2024, the upgraded Claude Sonnet 3.5 arrived on the Claude API, and a set of tools for use with that new model came with it. Anthropic itself defined these tools, which are known as the computer use tools. The model upgrade and the tools share that release date.